A recurring Claude Code job that must continue while your computer is switched off, or that should start in response to a GitHub event or an API call, belongs in the cloud. The feature for this is cloud scheduled tasks, which used to be known as routines. There are three places to set one up: the `/schedule` command in the Claude Code CLI, the Desktop app, and the web.